A cloud administrator at a ski-resort booking site receives a request from a teammate: grant a scheduled job permission to list the organization's Claude activity, including any views of its data by Anthropic personnel. The site uses Claude Platform on AWS, and the administrator prefers to add one named permission over guessing.

The job will read the Compliance API Activity Feed, where Access Transparency delivers `anthropic_access` events. On Claude Platform on AWS these requests are signed with AWS credentials, with no Compliance API key involved, so the permission lives in IAM. The job's IAM principal needs this action:

```text
aws-external-anthropic:ListComplianceActivities
```

With it, the job can send a signed `GET` to `/v1/compliance/activities` on `aws-external-anthropic.{region}.api.aws`. The Compliance API must also be on. Turning it on requires a different action, `aws-external-anthropic:UpdateComplianceSettings`.